**Q: Where's the list of XML tags that Claude supports? I don't want to use a name that isn't allowed.**

No official list of tag names exists for Claude prompts, so you choose your own. An XML tag is a plain-text label in angle brackets around one part of the prompt, and what matters is that its name says what's inside. That name is how Claude knows what the part is.

For an online shop's app on Claude Platform that sends two versions of a returns policy, `<old_policy>` and `<new_policy>` are good choices, and `<instructions>` suits the task description. A name such as `text_2` doesn't tell Claude much, because it says nothing about what the tag contains.